**Block types in a Claude web search response**

`TextBlock`, `ServerToolUseBlock`, `WebSearchToolResultBlock`, `WebSearchResultBlock` and `CitationsWebSearchResultLocation` are the block types found in a response where Claude has used its built-in web search tool (`web_search_20250305`). A block is one typed piece of the response. In that order, they carry Claude's explanation of what it is doing, the search query, the set of results, the individual results, and the text citations. The Claude Academy course "Claude with Google Cloud's Vertex AI" lists these five.